The prune in Anthropic's context-lifecycle tests was a short function inside the issue-triage agent's own code. At each task boundary it found search results longer than 2,000 characters and put a one-line extract in place of each. On an earlier Claude model without preserved thinking, it lowered the cost of the long run by 39% and did little or nothing for the 20-issue run. Don't use it on models with preserved thinking, such as Claude Opus 5.5 or Claude Haiku 5.5, because editing earlier tool results there can produce a 400 error.